`subscriptions/listen` has to be repeated after a reconnection on the stdio transport of the Model Context Protocol (MCP). Specification version 2026-07-28 states that if the connection is terminated and then re-established, the client MUST re-send the request to re-establish its subscriptions, the long-lived notification streams it had open. The reason is that the server holds no subscription state across reconnections.